# Two output formats in the k12-lesson-differentiation skill

Anthropic's k12-teacher-skills repository holds the agent skills included with Claude for Teachers. One of them, `k12-lesson-differentiation`, adapts an existing lesson into tiered versions for students below, at and above proficiency level. When the skill's step 5b finds a Design type, Claude follows the instructions in `rendering/claude-artifact.md`. These call for a single Design canvas per lesson. The canvas carries US-Letter pages that the teacher can edit in place in Claude and then export as a PDF for printing.

The content comes from a file named `differentiation.json`. Nothing in a document is left behind: all of it goes into that document's Claude Doc or onto its Design pages, and wording that is shared appears word for word. A block in the file identifies a kind of thing and leaves its appearance open. A `workspace` block, for instance, means only room to write, so Claude designs each block in whatever way serves the page.

Every document becomes either a Claude Doc or a set of Design pages, and the test is what the document needs, regardless of what it is called. A Claude Doc suits a reader to whom exact format and style do not matter. Design pages take over once element placement, spacing, font size or blank space matter, or once the document must print exactly as laid out. Uncertain cases go to Design pages.

Applied to a differentiated lesson, the test separates two kinds of document. Students write on each tier worksheet, which makes the worksheets Design pages. An adult reads the teacher plan, which makes it a Claude Doc when Claude Docs functionality is available. Where that functionality is missing, all of the documents become Design pages.